Fifty-eight cents covers an hour of agent coding in one worked example, and output is the largest part of it. The 15,000 output tokens cost $0.30 at $20/MTok (per million tokens), the 50,000 uncached input tokens cost $0.20 at $4/MTok, and the hour of session runtime costs $0.08. The $0.58 USD total is for a Claude Managed Agents session on Claude Opus 5.6 at Anthropic's published rates, not a session billed by AWS on Amazon Bedrock.